Hooks in the Claude Agent SDK are callback functions that run your code when an agent event occurs, such as `PreToolUse` before a tool call. If several of them match the same event, they run in parallel and can finish in any order. Write each hook to act independently. For example, an audit logger should not assume that an input validator registered on the same event has already completed.